**When tool search earns its keep on the Claude API**

Tool search, paired with `defer_loading` on rarely-used tools, makes tool definitions load only at the point they are needed. A tool schema is the definition of a tool that renders into the request and counts as input. The pairing starts to pay once schemas run past roughly 10K tokens, a total that MCP servers reach fast. Under that size the search step is overhead, so an application with a few light schemas does better leaving them as they are.